**Q: I set `ANTHROPIC_AUTH_TOKEN` to my customer's Linked billing token and ran the `ant` CLI, yet the usage landed on my bill. What happened?**

Check whether `ANTHROPIC_API_KEY` is also set in that environment. With Linked billing in the Claude Platform OAuth beta, some clients send the API key instead of the customer's OAuth access token when a key is present, and Anthropic can then bill you. Two clients behave this way: the `ant` CLI, and an Anthropic SDK client that reads the token from `ANTHROPIC_AUTH_TOKEN`. The fix is to unset `ANTHROPIC_API_KEY` everywhere a customer's access token is used, so that the token is the credential that gets sent.